**Q: I allowed `WebFetch(domain:example.com)` in Claude Code and assumed that covered `api.example.com` too. It doesn't seem to?**

It doesn't. `WebFetch(domain:example.com)` matches requests to `example.com` and nothing else. Subdomains need the wildcard form, `WebFetch(domain:*.example.com)`, which matches at any depth: both `api.example.com` and `a.b.example.com` qualify. That wildcard rule has the opposite gap, since it leaves out `example.com` itself.

To cover the domain and everything under it, list both rules:

```json
{
  "permissions": {
    "allow": [
      "WebFetch(domain:example.com)",
      "WebFetch(domain:*.example.com)"
    ]
  }
}
```

The wildcard rule needs Claude Code v2.1.172 or later to match fetches.